**`_create`, the handler for `create_subagents`**

`_create` handles the custom `create_subagents` tool in the Claude Cookbook's async subagents pattern (Anthropic Python SDK, `asyncio`). It reads the tool-use block's input and loops over `per_subagent_instructions`, spawning one helper per entry. If the list is omitted or empty, `or [""]` substitutes a single empty string, which yields exactly one helper.

```python
base = block.input["base_instruction"]
per = block.input.get("per_subagent_instructions") or [""]
```

For each `suffix` in `per`, the helper's opening user message is the base instruction followed by that suffix:

```python
first_user_turn=f"{base}\n\n{suffix}".strip(),
```